**Cleanup script in the sandbox: which steps survive?**

*End of each run, my script reads the session, then deletes a memory store, both through the Claude API. Limited networking. What breaks?*

The delete breaks regardless of key, and the read depends on who owns the key. These are the outcomes for a Claude Managed Agents (beta, header `managed-agents-2026-04-01`) cloud sandbox with `limited` networking:

| Call from the sandbox | Key from the session's organization | Key from another organization |
| --- | --- | --- |
| Delete a memory store | Fails | Fails |
| Read a session | Not affected | Fails |

The session's organization is the one that runs the session, including all its workspaces. Move the delete out of the sandbox. Move the read too if another organization owns the key, and do not replace that key with one from the session's organization.